The Strategic Design checklist in the Python guide of Anthropic's mcp-builder skill (anthropics/skills repository) includes three items about what an MCP server sends back. They read: "Response formats optimize for agent context efficiency", "Human-readable identifiers used where appropriate", and "Error messages guide agents toward correct usage". A developer should ensure each of them before finalizing a Python MCP server implementation.